While adding instruction packs to her hospitality company's MCP server, Amara plans a lean catalog response: just a name and a one-line blurb per pack, with clients calling back for details, as she does in her other APIs.

That design does not match SEP-2640, the MCP Skills Extension proposal created 2026-04-23. A skill there is a directory with at least a `SKILL.md`, and `skills/list` is the method that enumerates the skills a server serves. Each entry it returns is intentionally a complete manifest of the skill. It carries the verbatim `frontmatter` of the `SKILL.md` and the full `resources` set with digests. It is not a summary that a follow-up call fills in.

Amara should therefore put the unabridged frontmatter and the skill's files with their digests into every listed entry. If her catalog is large or generated, she may return an empty or partial listing.